Probability-weighted expected values, a table comparing scenarios, a decision tree visualization and risk-return profiles are the listed results for a request like "Develop three scenarios for this expansion project with probability weights". Producing them takes a definition and assumptions for each scenario, a probability weight for each, and a set of key performance indicators. The cases built are best, base and worst. This is the scenario planning capability of the custom Claude skill `creating-financial-models` in Anthropic's claude-cookbooks repository.